Scheduled work in Claude depends on how an admin has configured the Microsoft 365 tools that send, create, or update content. A Claude Code routine, or a cloud scheduled task set to "Automatically approve," can run such a tool with no one being asked, and the same can happen in "Automatically approve" mode. The setting that permits this on Team and Enterprise plans is Always allow on the Microsoft 365 connector's write tool. If the tool is on Needs approval instead, scheduled tasks can lose access to it.